An agent that produces spreadsheets might need the prebuilt `xlsx` skill, the prebuilt toolset `agent_toolset_20260401`, a model and a system prompt explaining its job. Claude Managed Agents keeps all four kinds of setting together in one reusable, versioned definition, so a developer does not have to define them afresh for each run. That definition is called the agent config, and it is supplied alongside an environment config, which defines the sandbox.